Monday morning leaves Daniel, an assistant at a recruiting firm, with a messy calendar. One candidate never appeared, another wants a later time, a third has withdrawn, and a recruiter who is off sick needs a colleague to take her interviews. The firm schedules everything in Zeeg.

Each of these jobs falls under `booking-operations`, a skill in the Zeeg plugin for Claude. Working through the Zeeg MCP tools, which the Zeeg MCP server provides, the skill books, reschedules, cancels or hands over Zeeg meetings, marks no-shows and finds open times. It is used when the user asks to schedule someone, find a slot, or move or cancel a booking.

Daniel asks Claude to mark the absent candidate as a no-show, find an open time and reschedule the second, cancel the third booking, and hand the sick recruiter's meetings over.